**Keeping a Claude project within quick reach**

*Any way to bookmark the project I open every day?*

Pin it. A pinned Claude project appears among your pinned items in the left side panel, and you can reach it from the projects and chats list that shows when you hover over the left side of your account. Pinning works from two places. On the "Projects" page, find the project, click the three dots ("..." button) in its upper right corner, and select "Pin" from the menu. Alternatively, open the project itself and click the pin icon in the upper right corner.